**Checklist: a monthly review of an application built on the Claude API**

A team that runs a Claude API application can set aside an hour each month to compare its assumptions with the current Claude Platform documentation. The four checks below each rest on specific pages.

1. **Find what changed since the last review.** Open the Release Notes at `https://platform.claude.com/docs/en/release-notes/overview.md`. Entries are dated, so read back to the day of the previous review. Note any entry that adds or changes a model, a feature, a parameter or a default.

2. **Look up unfamiliar features.** If an entry names a feature that nobody on the team has used, go to the Features Overview at `https://platform.claude.com/docs/en/build-with-claude/overview.md`. Its list states what each feature is for and where it is available, which settles whether further reading is worthwhile.

3. **Confirm the prices in the team's forecast.** The Pricing page, `https://platform.claude.com/docs/en/about-claude/pricing.md`, has the current rates per million tokens for input and for output. Prices also appear on Models Overview, `https://platform.claude.com/docs/en/about-claude/models/overview.md`, next to current model IDs, context windows and comparative latency for all Claude models. Use the second page when a price has to be weighed against those other properties.

4. **Pick one saving to try.** The Cost Optimization page at `https://platform.claude.com/docs/en/about-claude/models/optimizing-for-cost-and-intelligence.md` is written for reducing spend. It reports measured cost levers and the savings from caching and batching, compares cost per task across effort levels and across models, and covers budget controls and the use of several models.

Record the review date, since check 1 starts from it next month.